**Can I check which branch my session's GitHub repo is on?**

*My Managed Agents session has a repository attached, and I've lost track of the branch and where it's mounted. Does the API report that?*

The example response of List Session Resources (beta, Claude API, `GET /v1/sessions/{session_id}/resources`) shows both details on a resource with `"type": "github_repository"`:

```json
{
  "id": "sesrsc_011CZkZCKr6eXym1gWMPdQiu",
  "created_at": "2026-03-15T10:00:00Z",
  "mount_path": "/workspace/example-repo",
  "type": "github_repository",
  "updated_at": "2026-03-15T10:00:00Z",
  "url": "https://github.com/example-org/example-repo",
  "checkout": {
    "name": "main",
    "type": "branch"
  }
}
```

Here `url` gives the repository's address and `mount_path` is `/workspace/example-repo`. The branch sits inside `checkout`, which is an object and not a plain string: its `type` is `branch` and its `name` is `main`.